An events planner told Claude in her company's public design channel on Slack that all posters use the autumn color scheme. Later, in a different public channel, she asks about the posters, and Claude does not bring up that note.

The Claude Code 2.1.268 changelog lists this as a change to Claude Tag, Claude in Slack. Memory in public channels changed so that each channel keeps its own notes, and Claude no longer recalls notes it saved in other public channels. Workspace notes stay shared.

The color note belongs to the design channel where it was saved. She can ask her question in that channel or repeat the detail in the new one. Only workspace notes remain shared across channels.